*From a platform engineer:* "If `org:admin` is just a scope string, can't any teammate request it from the `ant` CLI and get admin powers over our organization?"

Requesting it isn't enough. `org:admin` is a privileged OAuth scope, the one used for organization-administration endpoints of the Claude API, and the server grants a privileged scope only when the user's role actually has it. A teammate whose role lacks it can ask at login, but the scope isn't granted.

Privileged scopes are also absent from the default scope set of `ant auth login`. Even a person with the right role doesn't receive `org:admin` from an ordinary login and has to request it explicitly. Running `ant auth status` shows what the active token carries.